**`set in Setup` in Claude Desktop sandbox messages**

`set in Setup` is wording that can appear in the sandbox status messages of a Claude Desktop SSH remote session. These messages report that the sandbox on the remote host couldn't start, isn't available for the operating system, or isn't fully applied. They normally refer to "your organization's sandbox". On a device that uses the local configuration file, they can name the sandbox `set in Setup` instead.